**Q: We already get invoiced by Anthropic for our Claude Platform usage. Can the Claude usage inside Niteshift be billed by Anthropic too?**

Yes, through linked billing, which Niteshift supports as a beta feature. The condition is that Anthropic bills your Claude Platform organization directly. If it does, you can link that organization in Niteshift, the cloud agent platform powered by Claude. Once the link is in place, Anthropic bills you for the Claude usage that takes place in Niteshift. You can pay for that usage with an existing Anthropic commitment or pay as you go, though some credits can't be used. Any subscription that Niteshift charges is billed separately.